**An MCP connector call returned a list of article links, and Claude can clearly see them. Tool results count as valid URL origins, so why won't web fetch open them?**

Only certain tool results count. The Claude API's web fetch tool accepts URLs from client-side tool results and from earlier web search or web fetch results, along with URLs in user messages. The MCP connector is a different server-side tool, and results from other server-side tools are not an allowed source. Code execution and tool search results are excluded in the same way.

Having Claude repeat the link doesn't help, since a URL found only in Claude's own output can't be fetched. Moving it to the system prompt doesn't help either: a URL that appears only there stays unfetchable until you also include it in a user message. The failed fetch returns `url_not_in_prior_context`.